**How `<encoded-cwd>` is formed**

`<encoded-cwd>` is the name of the directory under `projects/` where Claude Code keeps the sessions for a working directory, as in `~/.claude/projects/<encoded-cwd>/*.jsonl`. It is the absolute working directory with every non-alphanumeric character replaced by `-`. Names longer than 200 characters after conversion are truncated and given an appended hash, so for those, match on the first 200 characters of the converted name.

```text
/Users/me/proj  ->  -Users-me-proj
```